**Calling external tools without giving the agent their keys**

An agent built on the Claude Agent SDK can call a tool that requires an API key even though the key is absent from its environment, and tool credentials should be kept out of that environment when hosting. The agent sends the request without the secret. Once the request is outside the container, something on the outbound path attaches the key. That component is a proxy that injects credentials, and outbound tool calls should be routed through it.